`@claude approvals rerun` can also work when a GitHub App's bot account posts it on a pull request. Claude Approvals can act on that comment by starting an evaluation, in which classifiers such as Code Review can run and are billed. The bot's comment does not vouch for a fork's commit. Vouching is the step in which a maintainer with write access reads a fork's change so that classifiers can run for that commit.